An operations analyst collects a batch of emails, pastes them into a separate AI chat, and asks for a digest. She would like the email assistant to do that step itself when she presses a button.

The email-agent demo in the anthropics/claude-agent-sdk-demos repository supports this through actions, one-click operations whose TypeScript `handler` receives a `context` with access to email and AI. The handler calls the AI with `context.callAgent`, passing a `prompt` and a `maxTokens` value. In the example template that summarizes CEO weekly updates, the prompt string has the email content embedded in it, and the summary comes back as a string:

```typescript
const summary = await context.callAgent<string>({
  prompt,
  maxTokens: 2000
});
```

To automate her digest, she would search for the emails first, build their text into `prompt`, make this call, and then use `summary` in the rest of the handler.